When a connected tool returns no data for one part of a Business Pulse report, that part is dropped completely, header included, and missing data is the only permitted reason to drop it. Everything else stays in a fixed order that may not be rearranged. These rules come from the output template, `output_template.md`, a reference file for the business-pulse skill in the Small Business plugin that Anthropic publishes in its anthropics/knowledge-work-plugins repository on GitHub. The file describes itself as "the exact structure every pulse must follow."